**Claude Sonnet 5.6 replies run longer than I want. Fix?**

*They have to fit a small chat widget. Do I need a different model?*

Try changing the prompt first. Anthropic's recommended way to get shorter responses from Claude is prompt engineering: writing your instructions so they guide the model toward the length you want. For a small widget, that could be an instruction such as "Answer in two sentences."

Current Claude models, Claude Sonnet 5.6 among them, give engaging responses that suit rich, human-like interaction, and a compact widget may need less than that. You can try out different length instructions in the Claude Console at https://platform.claude.com/, which lets you test prompts in the browser. Anthropic's Prompting best practices guide offers further general and model-specific advice.